Every call from a wedding planner's RSVP parser began failing with a 400 error the day a contractor rewrote its HTTP layer. The request body was copied faithfully, including the guest schema in `output_format`, but the custom headers were dropped.

That field dates from the beta of structured outputs, the Claude API feature that makes responses follow a JSON schema. `output_format` is deprecated, and the API rejects it with a 400 unless the request also carries the `structured-outputs-2025-11-13` beta header.

There are two ways out. Restoring the header gets the old field working again, though the code stays on a deprecated path. The proper migration moves the guest schema out of `output_format` and into `output_config.format`, which requires no beta header at all. Since the new HTTP layer already omits the header, relocating the schema is the only edit left.